Parse the last `text` block of a Claude API stream that switched models, because a mid-stream refusal can leave partial JSON ahead of the `fallback` block. The fallback model normally keeps the request's format, though requests with a schema aren't always retried. The format disappears if a `fallbacks` entry omits `format` from its `output_config` under `server-side-fallback-2026-06-01`. Under `server-side-fallback-2026-07-01`, it disappears if `format` or the whole object is `null`:

```json
{"model": "<permitted fallback model>", "output_config": null}
```

That is how structured outputs behave with server-side fallback (beta).